**Q: Am I right that the Cora plugin for Claude only looks at CRM records when it answers a question about a customer?**

No, the CRM (customer relationship management system) is only one of five sources. According to Cora's listing in the Claude Marketplace, a component called the Account Brain holds persistent memory across a company's CRM, support tickets, product usage, calls and Slack. The listing says the result is that "every query is grounded in the whole customer relationship rather than one system's view of it." By Cora's description, then, a question about an account draws on tickets, usage, calls and Slack along with whatever the CRM holds.